"Available to install" and "Not available" are preferences that Team and Enterprise owners can assign to a plugin in their organization's Claude plugin marketplace. With "Available to install," the plugin appears on the **Discover** tab and members add it on their own. With "Not available," the plugin is hidden from members, which is useful for staging or deprecating plugins.